**An all-day session that needs several summaries**

A long `claude-mythos-5-1` session may need a second summary. You send the existing block and the older turns after it for compaction and hold back the newest exchanges. What returns is one block spanning the previous summary and those older turns, while the held-back exchanges are now its kept turns. Thinking that Claude produced after the first block went in is bound to that first block, and it stays valid if the second round satisfies the preserved-thinking conditions. The Claude API supports this as compacting again, in beta with `compact-2026-09-04`.